Projects in Claude Security, the beta vulnerability scanner for Claude Enterprise accounts, work best when there is one per service or team. That arrangement keeps findings attributable and spares reviewers from wading through results that belong to someone else. Repositories that work together, such as a backend and its client app, belong in the same Project so that Claude can trace issues across them. A Project can hold up to eight repositories.